# Troubleshooting session refresh on the Claude apps gateway

The Claude apps gateway refreshes a developer's session by exchanging a refresh token with the identity provider (IdP). The settings below are all in the `oidc` block of `gateway.yaml`.

**Developers repeat the browser login every `session.ttl_hours`.** Check `scopes`. It is a full override of the default `[openid, profile, email, offline_access]`, and a list without `offline_access` disables refresh tokens. The list must include `openid` in every case.

**Refresh responses contain no id_token.** By default the refresh request omits `scope`, and most IdPs return an id_token anyway. Some return one only when asked for `openid` again, which Okta documents for its refresh grant. Without an id_token, each refresh depends on the IdP's userinfo endpoint accepting the refreshed access token. Setting `scope_on_refresh: true` makes the gateway send the sign-in scope list on refresh too. It needs Claude Code v2.1.260 or later on the gateway server.

**Groups are missing after a refresh.** If sign-in or policy matching depends on groups and the refresh-time id_token leaves them out, add `userinfo_fallback: true`. The gateway then fetches missing email or groups from `/userinfo`, filling gaps only, while the id_token stays authoritative. The fallback is off by default and is needed for the Okta org server, Keycloak lightweight access tokens, and ADFS minimal tokens.

```yaml
oidc:
  scope_on_refresh: true
  userinfo_fallback: true
```

**Refreshes began failing at `token_endpoint` after you enabled `scope_on_refresh`.** An IdP that granted fewer scopes than were requested can reject the refresh with `invalid_scope`. Existing sessions can hit this as well if you add entries to `scopes` while the option is on. Unset `scope_on_refresh`.